`events/list` is the discovery method of MCP Events, a Beta extension of the Model Context Protocol. A client calls it to learn which event types a server offers. Before subscribing to one, the client validates its subscription arguments against that type's `inputSchema`. It then chooses a delivery mode (poll, push or webhook) from among those named in the same event type's `delivery` list.